**Named subagents launch as teammates**

A `name` on the Agent tool call changes what Claude Code starts in an interactive session with agent teams enabled. A subagent that Claude spawns from the main conversation with a `name` launches as a teammate instead, unless the call is a fork or passes `isolation` on the call itself. An `isolation` value in the subagent's frontmatter doesn't prevent it, and the teammate then runs in the main session's working directory.